Grace oversees a panel of eight law firms and has a calendar reminder to rerun her spend review for each one. It slips, and she ends up building the tables the night before partner meetings.

A scheduled task in Claude Cowork can run her custom `/counsel-spend-review` skill monthly across every panel firm. She either asks Claude to set one up or opens Scheduled in the sidebar. Asking looks like this:

```
Set up a scheduled task for the 1st of each month at 8am: run /counsel-spend-review for every firm on the panel and write the variance table and talking points to a subfolder named for the firm.
```

Because the output goes to a folder on her computer, the machine must be on and awake with the Claude desktop app open when the task runs.